Tuning a homework helper for an online chemistry course has turned into a slow loop. The developer edits a script, runs it, reads the raw output and edits again, and the teachers who know what a good answer looks like can't follow any of it.

The Claude Console has a visual agent builder for Claude Managed Agents that suits this stage of the work. At platform.claude.com/workspaces/default/agents/create/, the developer creates the agent, tests it and adjusts its configuration interactively, all before writing code. A teacher sitting alongside can suggest a change and see it tried on screen. When the helper behaves well, the course's backend runs that agent from code with the API. The Console agent builder is in beta on every model.